**Q: Which tax numbers end up in the estate brief?**

Step 3 of the estate-and-tax-brief skill in Anthropic's Claude for Financial Advisors plugin, the Prior-Year Tax Look-Back, has Claude pull two things from the estate platform (for example Wealth.com). One is the look-back report, which holds the filed year's actuals: filing status, AGI (adjusted gross income), taxable income, federal and state income tax, capital gains, dividends and deductions. The other is the set of year-specific tax constants. Those are the federal and state bracket tables for that year, plus any other constant the report carries for it, such as a standard deduction or capital-gains breakpoints.